**Q: I'm new to this. If I ask Claude something through the Supermetrics connector, what happens behind the scenes, and can I tell where a number came from?**

You can. Anthropic's case study on Supermetrics describes the flow in a few steps. A marketer asks a question, and Claude calls the relevant Supermetrics tools. The Supermetrics server then returns normalized data, drawn from hundreds of marketing sources, along with a source, a timestamp and the transformation logic. Every figure has its source and timestamp attached. Claude reasons over those answers and recommends what to do next.